**What kinds of apps does the Zoom plugin have in mind for Flutter and the Video SDK?**

It outlines four. The Zoom plugin is a Claude plugin for planning, building and debugging Zoom integrations, and it sits at `partner-built/zoom-plugin` in Anthropic's knowledge-work-plugins GitHub repository. Its Video SDK skill includes a Flutter guide with a page of high-level scenarios for Zoom Video SDK Flutter apps:

1. A custom mobile collaboration room
2. A telehealth or support session app
3. A live class or cohort experience
4. An event companion app

Each scenario gets two short points describing how such an app works. The file is `skills/video-sdk/flutter/concepts/high-level-scenarios.md` inside the plugin directory.